# Product requirements: an IDE agent panel for Claude Fable 5.2

This specification covers the panel where users watch a coding agent built on Claude Fable 5.2. Each requirement answers a behavior of that model.

**R1. Show tool activity as it happens.** Claude Fable 5.2 can run many tool calls in sequence with little text for the user, and its opening tool call might come with no statement of intent. The panel lists each call, so progress is visible without the model's narration.

**R2. Do not label every finished turn "Done."** During long, multistep tasks, Claude Fable 5.2 sometimes hands control back with work outstanding. The turn may close with remaining items, with an offer to carry on, or at an ordinary obstacle. This happens more often at `low` and `medium` effort (effort is the API parameter for thinking depth), so the panel displays the current level.

**R3. Ask who owns the code.** In Anthropic's testing on small coding tasks, prompts that were silent about ownership led Claude Fable 5.2 to build on the existing structure and to report nearby problems instead of fixing them. The project setup screen collects an ownership statement and adds it to the prompt when a conversation starts.

**R4. Break out subagent spending.** Subagents are helper agents that take on delegated parts of a task. Our prompts invite delegation, and in that setting Claude Fable 5.2 delegates readily. Because subagents can be a large part of a session's cost, the panel reports their usage separately. The level of delegation varies with harness and tasks, so we take our baseline from our own sessions.